A graduate student remembers that her advisor sent a file some weeks ago, somewhere in a long back-and-forth, but she can't recall when. She wants to know whether a mail plugin for Claude has the means to search and open messages and their files.

Superhuman Mail, a plugin in the Claude marketplace for Gmail and Outlook, says in its listing that users can search their inboxes and calendars from Claude. Of its 24 listed tools, these are for reading and searching mail:

```
query_email_and_calendar
list_threads
get_thread
get_message
get_attachment
get_labels
list_splits
```

Going by the names, `query_email_and_calendar` covers both mail and calendar, `list_threads` and `get_thread` deal with conversations, `get_message` deals with a single email, and `get_attachment` relates to the file she is trying to find.